**Q: Checking before I write this workflow: if I give Claude Code Action a `prompt`, it just runs on its own without anyone tagging @claude?**

Yes. Claude Code Action (`anthropics/claude-code-action`) picks its mode automatically from whether a `prompt` input is present, so modes need no manual configuration. With `prompt`, the action runs in automation mode and executes immediately, without waiting for an @claude mention. Leave `prompt` out and it runs in interactive mode, where it waits for @claude mentions in comments.

```yaml
# Automation mode - runs automatically
prompt: "Review this PR for security vulnerabilities"
# Interactive mode - waits for @claude mention
# (no prompt provided)
```